An OAuth app created in the Claude Console, after reading Anthropic's docs, is what a partner builds when it wants Anthropic to bill customers directly for the Claude usage in its product. Whether a review follows depends on the partner's own billing: without invoiced billing, the app is reviewed by Anthropic before going live. These steps are how a partner supports the beta feature called linked billing.